A contributor named Fatima submitted a proposal to a Model Context Protocol (MCP) Working Group and heard it was agreed, yet she cannot tell whether that settles it or whether someone higher must still sign off.

Community feedback about exactly this kind of unclear authority led SEP-2149, a Final process proposal created 2025-01-15, to use explicit authority tables in Working Group charters. Each table enumerates decision types and the approvals they require, so Working Groups and community members know what can be decided autonomously and what needs escalation. Fatima finds her proposal's decision type in the group's "Authority & Decision Rights" section and reads the level beside it.

She would find no such requirement for an Interest Group. Interest Groups are exempt because they produce recommendations rather than binding decisions. SEP-2149 does not reflect changes made after it was finalized.